**Q: How short can a prompt be and still get cached on Claude Opus 5.6? I assumed 1,024 tokens was the floor everywhere.**

The floor depends on the model, and for Claude Opus 5.6 it is 512 tokens. Claude prompt caching calls this the minimum cacheable prompt length. These models share the 512-token minimum:

- Claude Fable 5.2, Fable 5.1 and Fable 5
- Claude Mythos 5.2, Mythos 5.1 and Mythos 5
- Claude Opus 5.6, Opus 5.5 and Opus 5
- Claude Sonnet 5.6 and Sonnet 5.5
- Claude Haiku 5.5

Watch out for Claude Sonnet 5, which is absent from that list and needs 1,024 tokens. These numbers hold on the Claude API, Claude Platform on AWS, Claude Models on Google Cloud (Google managed) and Claude in Microsoft Foundry.